Three regional teams at a dental-supply distributor each host the same order-entry agent, one calling models through AWS, one through Microsoft's cloud and one through an internal proxy. A Claude model comes out after their server version shipped, and the platform lead wants one upgrade checklist for everyone.

That checklist has to branch, because on a self-hosted Claude Managed Agents server the steps follow `inference.provider`, the setting that chooses where model calls go:

- `anthropic` or `bedrock`: usually nothing, since the server finds the model in the provider's model list.
- `vertex` or `foundry`: add the model to `model_id_overrides`. If the account uses the Claude API ID, map that ID to itself.
- `gateway`: add the model to `model_map`, as for every model.

One step is common to all branches: whichever team changes a setting must restart its servers.